# The Quality Management Reference in the Zoom Plugin

Anthropic's knowledge-work-plugins repository on GitHub contains a Zoom plugin under `partner-built/zoom-plugin`. It is a Claude plugin for planning, building and debugging Zoom integrations. Its rest-api skill carries a reference file named `quality-management.md`, which describes itself as the authoritative endpoint inventory for the Zoom Quality Management API. The file says that it mirrors the official Zoom API Hub OpenAPI document for that product area.

Two addresses anchor the inventory. The canonical OpenAPI JSON is at https://developers.zoom.us/api-hub/quality-management/methods/endpoints.json, and the base URL for the API is `https://api.zoom.us/v2`. According to the file, its endpoint methods and paths are generated from the `paths` object of the official Zoom API Hub document.

The inventory is small. It counts 6 endpoint operations, where an operation is one HTTP method on one path, and these are spread over 5 path templates. Each operation is grouped under a label called a tag, and there are 2 tags:

| Tag | Operations |
|---|---|
| Evaluations | 3 |
| Interactions | 3 |

Every listed path starts with `/qm/`.

The file also states its own purpose: it is to be used for endpoint discovery and inventory. The rest-api skill has a separate `../examples/` folder, which the reference assigns to orchestration patterns. The reference says that those examples should not be treated as canonical for path names.